# Knowing when to stop: halt points in a Google Cloud customer-owned storage setup

Many failures in setting up customer-owned storage, a feature of the Enterprise Frontier Safeguards beta, are fixed by applying the Terraform file again. A few call for holding back instead. Changing what the file created can lose data or end Anthropic's access to your Google Cloud Storage bucket.

**The plan marks a grant as tainted.** If you see "is tainted, so must be replaced.", leave the plan unapplied and repair Terraform's state. For a grant that is in Google Cloud, run `terraform untaint` with its address. For one that isn't, run `terraform state rm` with its address and apply again.

**Terraform objects to your values.** "Instance cannot be destroyed." and "organization_id differs from the value that Terraform's state keeps" share a fix, which is to pass the values from the first apply. Halt if that first apply had the wrong `organization_id`: make no changes and contact your Anthropic account team.

**A template update would remove something.** **Test setup** in the Claude Console, or the Admin API's activate request, can report that the bucket comes from an earlier setup template. You then allow any new Anthropic accounts, download the current file over the old one through **Finish setup** (it asks for your project's ID), and run `terraform init` followed by the same apply command. Answer `no` and contact your account team when the plan fails or would destroy or replace anything. Otherwise, apply, wait 10 minutes, and test or activate again.

**A 503 keeps returning.** From the activate request or the workspace attach request, a 503 lacking `error.details.error_code` means Anthropic was unable to run its check. Retry in a few minutes, and go to your account team if it continues.